After generating three clips for a café's social ad, a freelance video editor notices that they don't move alike, although all three prompts asked for the same gentle push toward the barista. In one clip the instruction seems to have been skipped entirely.

The QuickDesign skill's first-frame reference, in the anthropics/claude-plugins-community repository, describes this outcome for the Seedance video model. It states that camera-motion direction within a 4-15 second segment is unreliable and fails in one of three ways. The direction gets ignored, and Seedance picks its own motion anyway. It gets randomized, so that three segments come out with three visibly different motion personalities. Or it adds prompt noise that competes with the scene description and the quoted speech. The fix that the reference gives is to delete the camera direction and state each segment's starting framing, such as "Medium shot framing chest-up".